**I want to build a skill for a Claude Code plugin. Is there a set order of steps, or do I just start writing?**

There is a set order. The skill-development skill, part of the plugin-dev plugin in the GitHub repository anthropics/claude-plugins-official, defines a "Skill Creation Process" and says to follow it in order. A step should be skipped only when there is a clear reason it is not applicable.

The first four steps are:

1. Understanding the skill with concrete examples
2. Planning the reusable skill contents
3. Creating the skill structure
4. Editing the skill

Writing SKILL.md, the file that every skill requires, falls under the fourth step, after the usage examples and the reusable resources have been worked out.